# Self-test for administrators of self-hosted Claude Managed Agents

**1. Risk detection paused an agent automatically. Can its non-administrator creator lift the pause?**
No. Only an administrator can lift an automatic pause, and the next risk check can pause the agent again. In the server's console, the unpause action is labeled **Resume**.

**2. You paused an agent at 14:00, then restored a database backup from 09:00. Is the agent still paused?**
Don't count on it. Pause requests and forced stops newer than the backup are lost in the restore, so agents can work again.

**3. The agent has a nightly scheduled deployment that you no longer want. What happens when you unpause?**
Scheduled deployments start sessions again. Pause or archive the unwanted one beforehand.

**4. A session passed its idle limit during a long pause. Are its files safe?**
It can lose `/workspace` soon after the unpause. Reset its idle time first.

**5. After unpausing, you send one `user.interrupt` event to a session. Is its turn finished?**
Not necessarily. The interrupt, sent by itself, closes open tool calls, but the agent can then answer an earlier message and call tools. Wait a few seconds, read the status, and list events with `order` set to `desc`. Repeat until the session is `idle` and no `session.thread_status_running` event is newer than the last interrupt.

**6. The session is `idle`, and its newest `session.status_idle` event has `stop_reason.type` `budget_reached`. What now?**
Stop interrupting. The turn can still continue if someone raises or removes the budget. If it must not, copy the files and then archive the session. That needs no new pause, but it is irreversible and `/workspace` can be lost.